The `environment_variable` credential is one of the types that a vault (the credential store in Claude Managed Agents, currently in beta) can hold. It lets an agent call a non-MCP API or CLI that requires a secret. The secret is substituted at egress, that is, as the request goes out. This credential does not suit every setup, with self-hosted sandboxes as one example. The alternative in such cases is a custom tool that keeps the secret host-side.